**How do I remove Claude from my Android device?**

*Need to uninstall the Claude app. Steps?*

To uninstall Claude for Android:

1. Find the Claude app on your screen and hold down on it until the menu options appear.
2. Click "App Info."
3. In the next set of options, select "Uninstall."

One warning applies if you pay for Claude: removing the app does not automatically cancel an active paid subscription. A Pro, Max, or Ultra subscription has to be canceled as a separate step, using the cancellation instructions for Claude for Android at https://support.claude.com/en/articles/8325617-cancel-your-pro-or-max-subscription#h_916bc20742.